**Q: Should my always-on agent copy ticket details from our issue tracker into its memory?**

Generally no; have it save a pointer. Anthropic's guide "Building always-on agents" gives a rule of thumb: memory should only hold what the agent can't look up again. Memory here is the separate store that an always-on agent relies on to maintain continuity across its many disjointed runs. When information already lives in another system, and an issue tracker is the guide's own example, the agent should save a pointer to it instead of storing the content itself in memory.